# Self-test: S3 and KMS settings for Enterprise Frontier Safeguards on Amazon Bedrock

Enterprise Frontier Safeguards (EFS) places retained Claude prompts and responses in customer-controlled storage. On Amazon Bedrock, a platform serving Claude to end customers decides for each eligible customer who holds the S3 bucket and KMS key, and the holder also reviews Safety Cases. Try each problem before reading its answer.

**Problem 1.** A company's standard bucket template adds an Object Lock default retention. AWS accepts the bucket. Is it ready for EFS?

*Answer:* No. Acceptance by AWS doesn't show that the bucket works, and deliveries to this one fail.

**Problem 2.** Which kind of bucket policy causes the same failure?

*Answer:* A policy that denies uploads sent without an encryption header.

**Problem 3.** A team configured S3 event notifications for `review-cases/` and stopped there. What remains?

*Answer:* Notifications for `review-notices/`. Both are set up so that no Safety Case goes unnoticed.

**Problem 4.** An end customer holds the bucket and asks how much S3 access the platform's AWS role needs. What is the reply?

*Answer:* `s3:GetObject` and `s3:PutObject`, limited to `amazon-bedrock-retention-storage-validation/*`.

**Problem 5.** The same customer granted those S3 actions and `kms:Decrypt` on the key. Is the grant complete?

*Answer:* It lacks `kms:GenerateDataKey`. The role needs both KMS actions on the key.

**Problem 6.** What does the platform do with that access?

*Answer:* It saves the customer's bucket on the customer's Bedrock project.